List Sessions, the beta Claude API endpoint (`GET /v1/sessions`) that returns Managed Agents sessions, is called on Google Cloud (Anthropic managed) with this curl command:

```bash
curl https://claude.googleapis.com/v1/projects/$ANTHROPIC_GOOGLE_CLOUD_PROJECT/locations/global/workspaces/$ANTHROPIC_GOOGLE_CLOUD_WORKSPACE_ID/invoke/v1/sessions \
    -H 'anthropic-version: 2026-10-21' \
    -H 'anthropic-beta: managed-agents-2026-04-01' \
    -H "Authorization: Bearer $(gcloud auth application-default print-access-token)"
```

The URL identifies the project, the `global` location and the workspace. Three headers follow: the API version, the Managed Agents beta, and a Google Cloud access token sent as a bearer token.